Telling Claude what a PDF contains, that extracting text calls for a library, and that pip installs it brings an instruction to about three times the length of a concise one: around 150 tokens instead of around 50. That background is unnecessary, because Claude can be assumed to have it. The shorter form is one line saying to use pdfplumber, followed by this Python:

```python
import pdfplumber

with pdfplumber.open("file.pdf") as pdf:
    text = pdf.pages[0].extract_text()
```

That line and snippet are the model of a concise instruction in an Agent Skill.